The trivago MCP server returns hotel options tailored to the details that a user provides, such as travel dates and location. Its results include prices from multiple booking sites. They also contain photos, key accommodation details and links where the user can learn more. The server is available through the Trivago listing in the Claude marketplace.